Devon sells handmade candles online and at weekend markets. He wants to know whether the money his card-payment services say they sent him matches the deposits recorded in his books.

The Reconciliation sheet answers that. It belongs to the close packet workbook produced by the month-end-prep skill in Anthropic's small-business plugin, and it places ledger deposits side by side with processor settlements from PayPal, Shopify, Square or Stripe. It has seven columns. Date (Ledger) and Amount (Ledger) give the ledger deposit date and amount. Processor names the service. Date (Processor) is the processor arrival date, and Amount (Processor) is the processor net payout. Delta is the ledger amount minus the processor amount, and Status labels the result. If Devon's ledger shows a deposit of 812.00 against a net payout of 800.00, the Delta is 12.00.